A retail chain's service desk has two kinds of routine work. Staff draft replies and ask quick questions all day, and a separate workflow condenses a large stream of support tickets into short summaries. Marcus, the Claude Enterprise admin, notices that both run on a high-consumption model.

For the staff, Claude Sonnet fits. It has Moderate token intensity and handles everyday tasks, writing, analysis, and Q&A. It works as a fast option for lighter everyday tasks, or as the default for groups doing high-volume, simpler work.

For the ticket summaries, Claude Haiku is worth evaluating. Its token intensity is Low, and it is best for simple lookups, summaries, and fast responses, with high-volume, lightweight automation as its recommended use. On high-volume, low-complexity workflows such as summarizing support tickets, Haiku can significantly reduce consumption.